**Q: I'm setting up a Windows laptop and a colleague told me the preferred way to get Claude Code is a one-line PowerShell command. Is she right?**

She is. On Windows, the recommended way to install Claude Code, Anthropic's agentic coding tool, is this PowerShell command:

```powershell
irm https://claude.ai/install.ps1 | iex
```

In the README of the anthropics/claude-code repository it appears under the label "Windows (Recommended)". A second Windows route exists through WinGet, `winget install Anthropic.ClaudeCode`, though that one is listed without the recommended label. The npm method is deprecated. After the install, move into the directory of the project you want to work on and run `claude`.